The trust boundary of an agent in Claude Managed Agents (beta) includes any GitHub repository mounted on its session, because the skills in `.claude/skills` are agent instructions. Whoever can commit to the repository can add a skill or alter one, and that covers a contributor, a merged external pull request and a compromised dependency. The platform loads the result at session start with no review step, and session tools such as `bash` and `web_fetch` give those instructions real reach. Mount only repositories you trust, and review `.claude/skills` first when a repository accepts outside contributions.